# Predict the output: three lines or fewer from a Claude batch in PHP

Three requests were submitted together as a message batch with the Claude API PHP SDK, in the order `intro`, `pricing`, `outro`. The batch has finished processing, and this code now runs:

```php
foreach ($client->messages->batches->resultsStream($batch->id) as $entry) {
    if ($entry->result->type === 'succeeded') {
        echo $entry->customID, ': ', $entry->result->message->stopReason, "\n";
    }
}
```

**Question 1. The `pricing` request errored and the other two succeeded. How many lines appear?**
Two. The condition admits only successful entries, and each prints its ID followed by a colon and the stop reason of its message.

**Question 2. Which line comes first?**
That can't be predicted. Batch results arrive in any order, so `outro` may precede `intro`. Printing `$entry->customID` on each line is what keeps the output readable.

**Question 3. The script prints nothing, although all three entries were yielded. What types could they have had?**
Each was `'errored'`, `'canceled'` or `'expired'`. Together with `'succeeded'`, those make up the four values of `$entry->result->type`.

**Question 4. A teammate rewrites the `echo` line with `$entry->customId` and `stop_reason`. Do those match the SDK's properties?**
No. The result entry's property is `customID`, with both final letters in capitals, and the message's property is `stopReason`. The same camelCase style shows up elsewhere in a batch workflow: `maxTokens` in a request's `params` and `processingStatus` on the batch object.

**Question 5. How would the loop also show the unsuccessful requests?**
Add an `else` branch:

```php
echo $entry->customID, ': ', $entry->result->type, "\n";
```